**Covering the 2026-07-28 behavior of an HTTP MCP server**

Testing an HTTP Model Context Protocol (MCP) server with the MCP Inspector's default settings leaves the 2026-07-28 behavior unexercised, because the Inspector defaults to the `legacy` protocol era. The recommended workflow therefore asks for the edge cases of an HTTP server to be tried twice, once per era. The second pass uses `modern`, which an ad-hoc target receives at launch through the `--protocol-era` flag:

```bash
mcp-inspector --server-url https://api.example.com/mcp --transport http \
  --protocol-era modern
```

Server Settings and the catalog file's `protocolEra` field are the other places to set it.